**Where to find templates for pushing Claude Code policy with device management tools**

An administrator preparing to roll out Claude Code managed settings through Group Policy, Intune, Iru, or Jamf can begin from a ready-made starter template. These templates are kept on GitHub in the `examples/mdm` directory of `anthropics/claude-code`, known as the MDM examples repository. The full address is https://github.com/anthropics/claude-code/tree/main/examples/mdm.